**Mock `meeting.started` event sent with curl**

A mock `meeting.started` event is how the Zoom plugin's testing guide (Anthropic's knowledge-work-plugins repository) exercises a webhook handler locally. curl POSTs it to `/webhook` with `Content-Type`, `x-zm-signature` and `x-zm-request-timestamp` headers. The JSON body has `event` and `payload`; all values shown are sample data.

```bash
LOCAL_WEBHOOK_BASE_URL="http://YOUR_DEV_HOST:3000"

curl -X POST "$LOCAL_WEBHOOK_BASE_URL/webhook" \
  -H "Content-Type: application/json" \
  -H "x-zm-signature: v0=test" \
  -H "x-zm-request-timestamp: $(date +%s)" \
  -d '{
    "event": "meeting.started",
    "payload": {
      "account_id": "abc123",
      "object": {
        "id": "123456789",
        "uuid": "abcd-1234-efgh",
        "topic": "Test Meeting",
        "host_id": "xyz789"
      }
    }
  }'
```